**`platform_signing_key_rotated`**

The activity type `platform_signing_key_rotated` in the Claude Compliance API (`GET /v1/compliance/activities`) is logged when an in-memory signing key is rotated. It names both keys involved: `old_signing_key_id` holds the tagged ID of the expired old key, and `new_signing_key_id` holds the tagged ID of the newly created key. `algorithm` refers to the new key. `key_group_identifier` is the key group identifier that links the old and new keys. All four fields are strings.